A user profile is how Anthropic distinguishes one end customer's Claude API traffic from the rest of a platform's traffic. The platform includes the profile's ID on every request it makes for that end customer. With those IDs, Anthropic can separate each customer's requests from the platform's own and from those of the platform's other customers, which allows a restriction or a ban to be applied to one user profile.